**Q: JPG video in Zoom RTMS goes up to 5 fps, so I figure JPG screen share does too. Correct?**

A: That is mistaken. Screen share in JPG or PNG is limited to a maximum of 1 fps, while the 5 fps cap applies to video. The manual WebSocket example in the partner-built Zoom plugin (anthropics/knowledge-work-plugins) gives these RTMS screen share parameters: `content_type` 3 (RAW_VIDEO), `codec` 5=JPG, 6=PNG or 7=H.264, `resolution` 1=SD, 2=HD, 3=FHD or 4=QHD, and `fps` from 1 to 30, subject to that JPG/PNG limit. Its sample requests JPG at FHD and one frame per second:

```javascript
{
  content_type: 3,     // 3=RAW_VIDEO
  codec: 5,            // 5=JPG, 6=PNG, 7=H.264
  resolution: 3,       // 1=SD, 2=HD, 3=FHD, 4=QHD
  fps: 1               // 1-30 (JPG/PNG max 1)
}
```